Tidying up after a day of experiments with Claude Managed Agents (beta) tends to involve three chores, and the Ruby SDK has a method for each. To see what environments exist, call `client.beta.environments.list`. To load one environment whose ID was stored earlier, pass that ID to `client.beta.environments.retrieve`. To get rid of a finished session, hand its ID to `client.beta.sessions.delete`. Environment calls and session calls sit in separate namespaces.

```ruby
all_envs = client.beta.environments.list
dev_env  = client.beta.environments.retrieve(environment.id)

client.beta.sessions.delete(session.id)
```